**Exact syntax to kill workflow runs on a `multiagent_20261001` agent? Claude Managed Agents, beta.**

```
workflows: {"type": "disabled"}
```

That value switches off dynamic workflows, the feature that lets the agent start workflow runs. Use it whenever workflows aren't wanted or the agent's cost has to stay down, since every agent in a run uses tokens.

It has to be sent explicitly. The `multiagent_20261001` type defaults to workflows on, so creating the agent or switching it to this type without `workflows` leaves them enabled, and `workflows: null` enables them too. Once the disabled value is set, later updates that omit `workflows` keep it off, but an update sending `workflows: null` turns workflows back on.